**Prompt caching: rank and reading**

Prompt caching holds first place among the free wins in Anthropic's guide "Optimizing for cost and intelligence". A free win cuts Claude API spend without touching quality; token hygiene, a prompt audit and batch processing are the others. The feature's page, platform.claude.com/docs/en/build-with-claude/prompt-caching, covers setup, cache lifetimes and diagnostics. The price of a cache read varies by model, so no one rate applies across the Claude family.